# Code Review: Reading Capability Flags from the Claude Models API

The Python functions below take `model`, a dictionary parsed from the JSON body of `GET /v1/models/{model_id}`. That request is Get a Model, the Claude Models API endpoint that retrieves one specific model.

```python
def has_pdf(model):
    return bool(model["capabilities"]["pdf_input"])

def has_adaptive(model):
    return model["capabilities"]["thinking"]["adaptive"]["supported"]

EFFORT_LEVELS = ["low", "medium", "high"]
```

**Comment 1, on `has_pdf`.** The value under `pdf_input` is an object, as in `"pdf_input": {"supported": true}`. A non-empty dictionary is truthy in Python whatever it holds, so this function ignores the actual flag. Read `supported` instead. In the endpoint's example response, every key of `capabilities` carries that boolean: `async_tools`, `batch`, `citations`, `code_execution`, `context_management`, `effort`, `image_input`, `pdf_input`, `server_tools`, `structured_outputs` and `thinking`.

**Comment 2, on `has_adaptive`.** The lookup skips a level. In the example response, `thinking` holds an overall `supported` flag and a `types` object. The entries `adaptive`, `between_tools`, `disabled` and `enabled` sit inside `types`, each with its own flag.

**Comment 3, on `EFFORT_LEVELS`.** Two levels are missing. The example's `effort` object has entries for `low`, `medium`, `high`, `xhigh` and `max`. They sit directly under `effort`, beside its overall `supported` flag, with no `types` wrapper.

The revised version follows those shapes:

```python
def has_pdf(model):
    return model["capabilities"]["pdf_input"]["supported"]

def has_adaptive(model):
    return model["capabilities"]["thinking"]["types"]["adaptive"]["supported"]

EFFORT_LEVELS = ["low", "medium", "high", "xhigh", "max"]

def supported_efforts(model):
    effort = model["capabilities"]["effort"]
    return [level for level in EFFORT_LEVELS if effort[level]["supported"]]
```